Two friends building a mobile app compare notes on whether Claude Code sends anything out when it hits an internal failure. Darius signs in with a Max subscription on a recent version, while Ines uses a plan other than Pro, Max or Ultra, and they suspect their defaults differ.

Their defaults do differ. When Claude Code uses the Claude API, error reports (error messages and stack traces from Claude Code's own internals) are on for Pro, Max and Ultra sign-ins on v2.1.198 or later, and off otherwise. Reporting also requires a direct connection to the Claude API and an organization without a zero data retention or HIPAA agreement. Ines has nothing to change. Darius can opt out with:

```
DISABLE_ERROR_REPORTING=1
```

Unlike `DISABLE_TELEMETRY`, this variable leaves feature-flag evaluation alone, so it does not put Remote Control at risk.